"Skills and/or projects in use" is one of the depth signals in Claude Enterprise analytics, the signals that measure how much members rely on Claude. It shows whether work is compounding into workflows that other members reuse. A low reading sends the admin to the organization's governance posture, with the question of whether that posture is letting transformative work spread.